**Q:** My allowed domains list in Claude Code's sandbox is empty, so every network connection is refused whatever permission mode I'm in. Isn't it?

**A:** An empty list doesn't guarantee that. While Bash sandboxing is on, your permission mode still decides what happens when a command tries to connect to a host you haven't allowed. It also decides when Claude asks to run a command unsandboxed, such as after a failure. This holds in both sandbox modes and even with an empty list of allowed domains. In `bypassPermissions` mode, for example, the command can connect with no network prompt.

Three things can refuse a host before your permission mode sees it: a denied domain, the `strictAllowlist` setting, or the managed `allowManagedDomainsOnly` setting.